Rafael contributes to an MCP SDK and has already written the code that handles long-lived notification streams: waiting for an acknowledgement, matching messages to their subscription and detecting a clean shutdown. He dreads writing it again for upstream happenings such as GitHub pushes.

He can share that machinery. In the Model Context Protocol Events extension (SEP-3415, created 2026-10-05, Final), push delivery uses its own request, `events/stream`, but that request follows the `subscriptions/listen` conventions so that SDKs can reuse their handling:

- The confirmation comes first.
- Every notification carries `io.modelcontextprotocol/subscriptionId`.
- A graceful close ends with an empty result.

Rafael factors those three behaviors into common code for both methods. He keeps the Events-specific state separate, because each `events/stream` request holds exactly one subscription with its own arguments, cursor and termination error.